**The `anthropic_beta_organization_webhooks` data source in the Anthropic Terraform provider**

The Anthropic Terraform provider manages an Anthropic organization and its Claude Managed Agents resources as code. It is in public beta, and Anthropic warns that breaking changes may require updates to a configuration. `terraform init` installs it from the Terraform Registry for any configuration that uses `source = "anthropics/anthropic"`. That is the only official source address. A provider runs with access to your Anthropic credentials, and one installed from any other address could read them.

Among the provider's data sources is `anthropic_beta_organization_webhooks`, which lists webhook endpoints. A webhook endpoint is a destination that event deliveries are sent to. The data source returns these endpoints in a read-only attribute called `items`, whose type is Attributes List.

Three arguments shape the request, and all of them are optional:

- `betas`, a List of String
- `max_items`, a Number
- `order`, a String

Every entry in `items` describes one endpoint through nine read-only attributes: `created_at`, `description`, `disabled_reason`, `enabled_events`, `id`, `name`, `state`, `updated_at` and `url`.

One of the nine carries an extra marking. The `url` attribute, which holds the HTTPS URL that deliveries are sent to, is a String marked Sensitive. None of the other eight attributes has that marking. Of those eight, `enabled_events` is a Set of String and the rest are plain Strings.